**I've built a few multi-agent setups, so I'd guess the best practices in the CLAUDE.MD of Anthropic's email-agent demo come down to picking the right agent, briefing it well and formatting the results. Close?**

That matches all three. The "Best Practices" list in email-agent/agent/CLAUDE.MD, in the anthropics/claude-agent-sdk-demos repository, begins with "Choose the right agent", on the grounds that each agent is optimized for specific tasks. Next comes "Provide context", which means giving agents clear instructions about what is being looked for. The third is "Format output properly", which the file explains as using markdown and email ID references for clarity. Those references take the form `[email:MESSAGE_ID]` and are clickable in the demo's UI.